Two teammates on a meal-delivery support assistant disagree. One insists their code never touches old turns in Claude API conversations, and the other suspects a helper function does. They want evidence from real traffic.

The first two steps of `/claude-api preserved-thinking-migration`, a subcommand of the `claude-api` skill in Claude Code, supply it. The background is preserved thinking: a `thinking` block is valid only while its prefix (the `system` prompt, `tools`, and earlier messages) is unchanged.

Scope comes first. The skill checks whether the integration is affected, then sends three test requests to verify that the API reports an edit made on purpose. These are real, billed Messages API requests that need approval beforehand. Find follows: the skill captures a few of the team's own multi-turn sessions, diffs each request against the next, and lists every spot where the code edits the prefix.